**What is the HIPAA status of Claude's search results feature?**

*I'm filling in a table of Claude API features, and I have a blank in the HIPAA column for `search_result` content blocks. A colleague guessed they're excluded. What should go there?*

Write "Eligible". Search results, the content blocks of type `search_result` that let Claude cite your own documents with the source and title you give them, are eligible for HIPAA readiness. The applicable endpoint is `/v1/messages` with a `search_results` source.

If your table also has a column for zero data retention, the feature is eligible there too, with a note that restrictions apply to Covered Models. That note belongs to the zero data retention status, while the HIPAA status is listed simply as eligible.